When the wording of a formal report is already decided, it can be written into the prompt in full so that Claude turns it into a file. The Claude Cookbook's financial applications notebook (October 15, 2025) takes this approach in the last step of its reporting pipeline. The text sits under capitalized headings, among them EXECUTIVE SUMMARY, KEY METRICS and NEXT STEPS, followed by the instruction "Format as a professional technical document." The prompt is sent with the `pdf` Skill.